Rafael, a recruiter, does nearly all of his work in Chrome tabs and is tired of shuttling text between web pages and a separate Claude window. He asks IT whether Claude can live in the browser. The administrator's reply is a question: would the company have any control over such a thing?

Both of them are describing Claude in Chrome, Claude's browser extension. For Rafael, it puts Claude in the browser he already uses. For the administrator, it comes with permissions and admin controls, so it can be governed as part of a Claude Enterprise deployment. A sensible order is for IT to review the permissions, the admin controls and Anthropic's safety best practices for the extension, and then for Rafael to set it up. A video walkthrough of the extension is also available.